`anthropic.ToolParam` defines a tool, a function that Claude can ask to call, in the Anthropic Go SDK. It has a `Name`, a `Description` set with `anthropic.String`, and an `InputSchema`. A pointer to it is wrapped in `anthropic.ToolUnionParam` under `OfTool`, and a slice of those wrappers is assigned to `Tools` in `anthropic.MessageNewParams`. `GetCoordinatesInputSchema` here is an `anthropic.ToolInputSchemaParam`:

```go
toolParam := anthropic.ToolParam{
	Name:        "get_coordinates",
	Description: anthropic.String("Accepts a place as an address, then returns the latitude and longitude coordinates."),
	InputSchema: GetCoordinatesInputSchema,
}
tools := []anthropic.ToolUnionParam{{OfTool: &toolParam}}
```